**Q: If Claude Code puts me in auto mode without my choosing it, will I be told?**

Yes, the first time it happens. When the built-in default first starts one of your sessions in auto mode, the mode where a classifier model reviews actions instead of you, Claude Code displays a notice that links to the documentation on permission modes.

Where and how long it appears depends on the surface. In a terminal, the notice shows a single time, at the top of the session. In the VS Code extension, it sits on the new-conversation screen and stays there until you dismiss it. If you'd prefer a different mode after seeing it, switch the running session with Shift+Tab in the CLI or the mode indicator in VS Code.